A biotech platform team's internal dashboard shows sandbox and network details for each agent session. After the move to self-hosted Claude Managed Agents 0.20.0, several panels go blank because their reads return `400`.

Four routes under `/cma-server/` now need an additional beta:

- `sessions/{id}/sandbox`
- `sessions/{id}/egress`
- `environments/{id}/sandbox_options`
- `admin/model_requests/{message_id}`

Add `self-hosted-2026-12-01` to the `anthropic-beta` header on each request to these routes, keeping any values the header already carries:

```
anthropic-beta: self-hosted-2026-12-01
```

The value belongs on those individual requests and should stay out of the client's default headers. Timing depends on the starting release. A team on 0.18.0 makes the change before the maintenance window, while a team on 0.17.0 or earlier adds the value only after the upgrade.